**If three cache markers inside one browser use batch action merge into one breakpoint, they only use up one of my allowed breakpoints, correct?**

They use up three. A Claude API request may have at most four cache breakpoints, and each `cache_control` marker is counted toward that limit on its own.

The merging you describe is real, but it concerns only the effect. In a computer use or browser use batch action, a marker on any of the turn's member `tool_use` or `tool_result` blocks is accepted and takes effect at the end of the batch. Three markers therefore produce one breakpoint while consuming three of your four slots. Set at most one marker in any turn.